**Q: I write Go, my teammate writes Ruby, and we keep disagreeing about what the Claude Managed Agents agent fields are called. Who's right?**

Possibly both of you, because the names differ by SDK. For agents in Claude Managed Agents (beta), Go and C# capitalize the fields: `Name`, `Model`, `System`, `Tools`, `Skills`, `Multiagent`, `Description`, `Metadata`, and `Effort`. Ruby spells the `system` field `system_`, with a trailing underscore. The field with the most variants is `mcp_servers`:

| SDK | Name for `mcp_servers` |
| --- | --- |
| Go | `MCPServers` |
| C# | `McpServers` |
| Java, PHP | `mcpServers` |

Go and C# part ways on that one, so watch the capitalization of "MCP".